When you read back a Claude Managed Agents session, the tool calls governed by a fixed permission policy fall into two pairings. A call that paused for your approval because its policy always asks shows `"ask"` in `evaluated_permission` and `{"type": "always_ask"}` in `evaluation`. A call that ran because its policy always permits it shows `"allow"` together with `{"type": "always_allow"}`. For custom tools, whose events are `agent.custom_tool_use`, an `"allow"` leaves the call for your application to run.